**A sample line for testing a cleanup tool**

Yuki is writing unit tests for a tool that drops retired plugin marketplaces from her team's Claude Code setups. She needs a realistic sample of what a successful removal prints, so that her test fixture matches real output.

The shell command `claude plugin marketplace remove` produces structured output when given `--json`:

```bash
claude plugin marketplace remove your-marketplace --json
```

The last line of stdout is this object:

```json
{"command":"marketplace-remove","outcome":"ok","marketplace":"your-marketplace","message":"Successfully removed marketplace: your-marketplace"}
```

In it, `command` identifies the operation as `marketplace-remove`, `outcome` reports `ok`, `marketplace` holds the name that was acted on, and `message` carries the readable description. Her tests should treat `marketplace` as optional, since that field appears only when it applies.